**Where `ant beta:sessions connect` can run**

Run without the `--web` flag, `ant beta:sessions connect` works only in an interactive terminal. That makes this form of the command, part of `ant` CLI 1.32.0 and later, unsuitable for scripts that deal with Claude Managed Agents sessions. Scripts have two other commands to use in its place: `ant beta:sessions:events stream` and `ant beta:sessions:events send`. The `--web` flag is the option that opens the session viewer in a browser instead of the terminal.